A clean run of an `ant` CLI command does not prove that the setup for Claude Platform on AWS is complete, since a missing workspace ID throws nothing. Routing there depends on two environment variables, `AWS_REGION` and `ANTHROPIC_AWS_WORKSPACE_ID`, involves no client construction, and covers every command other than `ant beta:worker`. The way to verify it is `ant auth status`.